A language-tutoring app stores every lesson's history in its own database and resends the entire conversation with each new student reply. The developer would like to send only what is new.

The Claude API's beta `thread` parameter provides server-held conversation state, called a Thread. On the first request, he asks the server to hold the conversation's state under the response's `id`:

```json
{"thread": {"type": "create"}}
```

On a later request, he resumes from a previous response and puts only the new turn's messages in `messages`:

```json
{"thread": {"type": "continue", "previous_message_id": "<id of the previous response>"}}
```

The response shape is unchanged, so the code that reads Claude's replies stays as it is. `thread` is optional and is also among the fields of a beta Message Batch request's `params`.